**Q: In the LlamaIndex + Claude multi-document recipe it's one vector index per document, I think?**

Two indexes per document, actually: a vector index and a summary index. The Claude Cookbook recipe "Multi-document agents" (published March 2, 2024) builds both from the same loaded document and turns each into a query engine with `.as_query_engine()`. In the Python below, `wiki_titles` lists the five cities and `city_docs` maps each title to its loaded Wikipedia text:

```python
from llama_index.core import SummaryIndex, VectorStoreIndex

for wiki_title in wiki_titles:
    vector_index = VectorStoreIndex.from_documents(city_docs[wiki_title])
    summary_index = SummaryIndex.from_documents(city_docs[wiki_title])
    vector_query_engine = vector_index.as_query_engine()
    summary_query_engine = summary_index.as_query_engine()
```

The vector engine then backs the agent's tool for retrieving specific context, and the summary engine backs its tool for summarization questions.